Looking up competitors' ads from a terminal with QuickDesign can start from a brand search, using `brands [--search] [--limit]` or its alias `search <query>`. With a brand ID in hand, `brand <brandId>` returns that brand and `brand-ads <brandId> [--status] [--sort] [--limit]` returns its ads:

```bash
quickdesign spy brand-ads <brand-id> --status active --sort most_impressions --limit 5
```

For top ads across brands there is `best-ads [--limit] [--category-id] [--status]`. A trending feed comes from `trending`, and the personalized `for-you` feed needs an authenticated user. All seven are subcommands of `spy`, the Spy Brands group in the QuickDesign CLI.